**Renewing access on a customer billing connection**

To get a fresh access token for a `billing:attribution` connection in Claude Platform OAuth (beta), an app spends its current refresh token, which is good for one use, and keeps the replacement that comes back. No `scope` parameter may appear in this request. The app posts to `https://auth.claude.com/v1/oauth/token`, authenticates with its client ID and identity-provider JWT, and sets `grant_type` to `refresh_token`. The body parameters are:

```
grant_type=refresh_token
refresh_token=<refresh token>
client_id=<client ID>
client_assertion_type=urn:ietf:params:oauth:client-assertion-type:jwt-bearer
client_assertion=<JWT>
```